**Where can I actually see the service account that agent sessions use?**

*Someone mentioned that Claude Managed Agents usage can land on an Anthropic-managed service account. I listed our service accounts through the Admin API and looked at the ones we made, and found nothing. Where is it visible?*

Both of those places leave it out. The account, whose ID starts with `svac_`, isn't listed with the service accounts that you create, and the Admin API's service account endpoints don't return it.

Look on the **Usage** page of the Claude Console (`platform.claude.com/spending/api-usage`). The **Account** filter lists it by ID, and setting **Group by** to **API key** shows its usage under the label **Managed Agents**. Anthropic creates one in each workspace where sessions of the Managed Agents beta run.